**Lab exercise: a Python cleanup step for a failed unlink**

*Setup.* Your service unlinks Linked billing customers through the Claude API. (Claude Platform OAuth is a Beta Service that can change and might not be suitable for production use.) It POSTs `{"oauth_app_id": "<your app's client ID>"}` to `https://api.anthropic.com/v1/user_profiles/{id}/unlink` with these headers:

- `authorization: Bearer $ANTHROPIC_AUTH_TOKEN`, the operator service account's access token
- `anthropic-version: 2026-10-21`
- `anthropic-beta: user-profiles-search-2026-08-30`
- `content-type: application/json`

That call ends all of that app's connections on the profile, just as an `auth.claude.com` revocation request with `user_profile_id` does. Its `revoked_connection_ids` is empty when none was active.

*Task.* The call returned `503`, so it might have ended only some connections. Finish the unlink without ending a connection that the customer made afterward.

*Solution.* Revoke each `connection_id` stored before the failure. `CLIENT_ASSERTION_FILE` names the file that holds your client assertion, a JWT.

```python
import os
from pathlib import Path

import httpx2  # comes with the Anthropic SDK

stored_ids = ["ocon_01HV9Z"]  # saved before the failed request
assertion_file = Path(os.environ["CLIENT_ASSERTION_FILE"])

for connection_id in stored_ids:
    response = httpx2.post(
        "https://auth.claude.com/v1/oauth/revoke",
        json={
            "connection_id": connection_id,
            "client_id": "clid_01ABcDeFgHiJkLmNoPqRsTuV",
            "client_assertion_type": "urn:ietf:params:oauth:client-assertion-type:jwt-bearer",
            "client_assertion": assertion_file.read_text().strip(),
        },
        timeout=10,
    )
    if not response.is_success:
        raise RuntimeError(f"Revoke failed: {response.status_code} {response.text}")
    print(response.json()["revoked_connection_ids"])
```

*Discussion.* The credentials differ between the routes. Revocation uses the app's client authentication and sends no beta header. It works at any time. Retrying the unlink endpoint with backoff fails the task, because it also ends a newer connection, and it works only within a day of the first request.